Luis spent the morning debugging a data pipeline with Claude Code in a terminal on a Linux server, using Amazon Bedrock. Now he would rather work in a desktop window, and he is pasting chunks of the old conversation into a fresh chat to rebuild the context.

Claude Desktop can continue that conversation directly. On Amazon Bedrock, users can pick up a Claude Code session saved on a Linux or macOS SSH host and carry on with it in Claude Desktop. This requires Claude Desktop 6.28899.6 or later, and the device, the host and the saved session must all use Amazon Bedrock. Luis starts a new session in **Code** on that host, in the folder the earlier session ran in, types `/resume` before sending anything, then selects the session and sends a message.